**Troubleshooting: my Managed Agents client never exits while following workflow runs**

**Applies to:** Claude Managed Agents (beta) sessions whose agent starts dynamic workflow runs, followed by a client loop on the session's event stream.

**Symptom:** Events stop arriving and the loop keeps waiting.

**Background:** A correct run-following loop has two exits: a `session.status_idle` with `end_turn` while no run is open, and `session.status_terminated`. It waits at any other idle by design, so the cases below need code of your own.

**Cause 1: an unanswered confirmation.** Look for an `agent.tool_use`, `agent.mcp_tool_use` or `agent.custom_tool_use` event with `evaluated_permission` equal to `ask`. This comes from `always_ask`, or from `auto` when it reaches no determination, and the call stays paused indefinitely until your client replies. Add a branch that answers these events and denies when the process is unattended. Do not unblock the loop by approving everything, since `always_ask` would then mean always allow.

**Cause 2: the last idle was `budget_reached`.** The session is paused at its budget. Normally the agent takes a turn on a run's ending notice, which the server sends after `workflow_run.status_ended`. For a run that ends during the budget pause, that turn happens only once you raise or remove the budget.

**Cause 3: the last idle was `retries_exhausted`.** The agent gave up on an error. The idle does not reveal whether this happened before or after the agent read a run's notice, so it is not completion. If the session returns to `running` without your input, the agent is taking its turn on a notice; wait for the next idle. If it doesn't, handle it as a failed agent turn: send a `user.message` so the agent can go on, or read each run's result from its `workflow_run.status_ended`.